**Q: Isn't the batch output limit 300,000 tokens with the beta header? That's what we use on Claude Sonnet 5, and I expected it to carry over to Claude Opus 5.6.**

It doesn't carry over. The `output-300k-2026-03-24` beta header raises the batch cap to 300,000 on Claude Opus 5.5, 5, 4.8, 4.7 and 4.6 and on Claude Sonnet 5.5 and 5. That extended batch output isn't available on Claude Opus 5.6, where a batch request with `max_tokens` above 128,000 returns an error even when the header is present.

Set `max_tokens` (`maxTokens` in Java and PHP, `MaxTokens` in C# and Go) to 128,000 or fewer for Claude Opus 5.6. Any workload that needs longer output in a single turn should remain on your current model, Claude Sonnet 5 in your case.